The `system` parameter of `client.messages.create` in the Anthropic Python SDK carries the system prompt, and it is where a response-language instruction for Claude belongs. This Messages API call to Claude Opus 5.6 asks for French replies even though the user writes in English:

```python
client = anthropic.Anthropic()

message = client.messages.create(
    model="claude-opus-5-6",
    max_tokens=1024,
    system="Always respond in French, regardless of the language the user writes in.",
    messages=[{"role": "user", "content": "How do I reset my password?"}],
)

print(message.content)
```

The user's question goes in `messages`, separate from the language rule.